"Update in Claude" can appear on a custom iOS widget (beta on Pro, Max, and Ultra) after about seven days without the Claude app, when the widget can stop getting new content. Open the app at least once a week if the widget uses a connected app, Claude, or location, or gets its content from a scheduled task or a chat. Location readings stop after seven days. A scheduled task keeps running until it is deleted.